Approximate values aren't enough when preparing Keycloak for self-hosted Claude Managed Agents: the administrator starts with the MCP server's exact URL and scope names in hand. The names are needed because each MCP server scope gets a client scope called the same thing. Every such client scope also has one switch enabled under **Settings**, namely **Include in token scope**.